October 2026 appears twice in the specifications of Claude Opus 5.6. One occurrence is the training data cutoff. The other marks the date through which the model's knowledge is at its most extensive and reliable, a value called the reliable knowledge cutoff. A developer judging how far to trust the built-in knowledge of `claude-opus-5-6` about a given period can use that single month for both values.